A seasonal push, a launch or a trade show is the kind of dated reason that justifies planning a small business's content 60 or 90 days ahead. Without a reason tied to a date, the plan covers 30 days and is not stretched further. This rule on how far the content calendar reaches is the horizon default of the social-content-engine skill, which ships in Anthropic's Small Business plugin.